**Where to place an upstream that has no `groups` list**

An upstream without `groups` in the Claude apps gateway serves every developer, so it belongs at the end of `upstreams` in `gateway.yaml`. The gateway tries upstreams, its inference destinations, in listed order. Placed earlier, the open entry would take a team's requests ahead of the upstream reserved for that team. This matters whenever other upstreams are restricted with `groups`, which requires Claude Code v2.1.314 or later on every gateway replica.